**A handler that worked for one call and fails on two**

Code that grabs the first `tool_use` block and moves on appears correct as long as turns hold a single call. It breaks when `claude-opus-5-6`, using the browser use tool (`browser_toolset_20260801`) on the Claude API, returns `navigate` and `read_page` together. The second call never runs and never gets a result, and the API rejects a request with an unanswered call. The fix is to visit each entry in `response.content` and process every browser `tool_use` block found there.